Pyvar Arch API Gateway, a plugin in the Claude marketplace on claude.com, carries the developer tier Verified. The marketplace defines that tier this way: "Verified plugins come from developers whose identity Anthropic has verified." The label therefore tells a reader that Anthropic has verified the identity of the developer behind the Pyvar Arch API Gateway plugin.